The `discover` component is part of the Orbit by Postman API and MCP Server plugin in the Claude marketplace. According to the plugin's listing, it returns API endpoints that carry `evaluateGuide` fields, which show what each API can and can't do. After the user picks APIs from those results, `discover` can generate an integration task brief for the chosen ones.